# Code review: an advisor event logger for Claude Managed Agents

**Change under review:** a Python script that runs a Claude Managed Agents session (beta header `managed-agents-2026-04-01`), logs each advisor consultation, and exits. The advisor is the stronger model that the session's working model consults mid-turn.

**Comment 1: the renderer rejects anything that is not text.**

```python
def render_block(block, render_text):
    if block.type != "text":
        raise ValueError("unexpected block")
    return render_text(block)
```

Passing tests today proves little here. Whether we may read a consultation depends on the advisor model, under the Anthropic policy that also governs the Messages API advisor tool. That policy can change with no API change, so `redacted` blocks could start arriving without any edit on our side. Both block types are normal input. Print a marker instead of raising:

```python
def render_block(block, render_text):
    if block.type == "redacted":
        return "[redacted advice: content withheld by the advisor model's policy]"
    return render_text(block)
```

**Comment 2: keep the metrics for redacted consultations.** The script drops the log row when it finds no text. Redaction hides the content only. The advisor thread, its status transitions, its timing and its usage are all still available, so the row can record tokens and `usage.list_cost` as usual.

**Comment 3: the script exits without cleanup.** Wait until the session is idle, then archive the session and its environment:

```python
from utilities import wait_for_idle_status

BETAS = ["managed-agents-2026-04-01"]
wait_for_idle_status(client, session.id)
client.beta.sessions.archive(session.id, betas=BETAS)
client.beta.environments.archive(env.id, betas=BETAS)
```

Note that `wait_for_idle_status` is imported from a separate `utilities` helper module, not from `anthropic`.